Unstructured Transform, a plugin in the Claude marketplace, processes documents through a configurable pipeline with four steps. It partitions documents into structured elements such as titles, paragraphs and tables. It optionally enriches those elements with vision-language passes. It chunks the content for retrieval. It also generates embeddings for a vector store. Enrichment is the step that the plugin's listing marks as optional.